On her first week at an architecture firm, Mei wants to ask Claude a question in Slack, but she can't tell whether the firm has set it up at all.

Slack's autocomplete answers this for Claude Tag, the product that responds to `@Claude` mentions in Slack. Mei starts typing `@Claude` in any channel and watches the suggestions. If Slack completes it to a Claude app with an app badge, the app is installed in the workspace. Should more than one Claude app appear, she checks with her Claude admin, the person who manages the firm's Claude account at claude.ai, about which one to use.

The check fails when nothing autocompletes or when the only match is a person named Claude. In that case the app isn't installed, and the Claude admin needs to set it up.